**Q: How can I tell what got skipped after adding my Claude Science app work to Claude? I'm on a Team plan and my allowed websites seem to be missing too.**

The final screen of the process lists any skills, Specialists or large files that were skipped, and it lets you download a full report. Pro, Max and Ultra users also get an **Add** button there for some of their custom connectors.

Your missing websites are expected. On Team and Enterprise, the websites you allowed in the standalone Claude Science app don't come over automatically. Copy your list, or look it up in the full report, then ask your admin to add those sites.